A podcast network's publishing agent, built on the Claude API, sends finished episodes to partner sites. Its tool takes a destination URL as free text, and the agent also reads partner emails that could suggest a "new upload link".

For a risky step, a URL, address or payee shouldn't be used straight from Claude's call. Tool output can carry text from outsiders, and instructions planted in it might try to redirect Claude toward a value that the attacker chose. There are two designs that avoid this. In one, the tool takes a partner ID and the network's code looks up the URL in its own records. In the other, the tool still receives a URL, but the code checks it against a list that the network keeps and refuses anything else.

Injected text can still affect which listed destination Claude uses and when, so tool output remains untrusted.